**Glossary: Claude Enterprise member administration terms**

**Member endpoints.** The Admin API routes under `/v1/organizations/users` that act on people in a Claude Enterprise organization. `GET` on the collection lists members, `GET /{user_id}` reads one, `POST /{user_id}` changes a role, `DELETE /{user_id}` removes a member, and `POST /{user_id}/sign_out`, which is in beta, signs a member out everywhere.

**`read:members`.** The Enterprise Admin API key scope for the two `GET` routes. A key intended for signing people out also needs it if the key will look members up by email address.

**`write:members`.** The scope for role changes, removals and sign-outs. A key with this scope works only in the organization where it was created. Each linked organization therefore needs a separate key, and that organization's primary owner creates it. Create the sign-out key before it is needed.

**`write:rbac_groups`.** The scope required on top of `write:members` when a role change sets `managed`.

**Sign-out reach.** The extent of a sign-out request. It covers the person's whole Claude account and not just the organization that sent it, so sessions in their other organizations and on an individual plan end too.

**Sign out everywhere.** An action on the Members page of claude.ai organization settings (https://claude.ai/admin-settings), which an owner can use when no key exists yet. It ends the same sessions, trusted devices and OAuth tokens as the API request and removes the same push-notification registrations. It isn't available for the owner's own account. Owners end their own sessions from their account settings in claude.ai.